The settings for a public library's reading-recommendation agent sit on a wiki page. Whenever a librarian asks for a tweak, the developer edits the page and then retypes the values into a one-off HTTP request, and the two have drifted apart more than once.

For Claude Managed Agents (beta), most users should define agents and environments as version-controlled files and sync them with the Anthropic CLI:

```
ant apply
```

The library's developer moves the agent and environment definitions out of the wiki into files in the repository, commits each tweak there, and runs the command to sync it. The files become the single place where the definition is written down. The CLI is not a separate system: the REST endpoints that he was calling by hand are the underlying API that both the CLI and the SDKs drive.